**Can I use an Enterprise custom role to let one group always-allow connector tools in Cowork while the org-wide setting stays off?**

No. Role grants can't override the organization setting **Allow "Always allow" for connector tools**, which controls whether members can skip per-task approval for write-capable connector tools in Claude Cowork. On Enterprise plans, that setting and custom role grants operate together, and the most restrictive layer wins. As long as the setting is off in Organization settings > Cowork (under **Permissions**), members of that group keep approving those tools per task, whatever their role grants. The Help Center article "Manage custom roles on Enterprise plans" explains the full layering model.